Renovation quotes at a contractor's website come from a Java service with a stable code path and an experimental one on the Claude API's beta types. The developer used to keep a note of which long method name added a list of blocks in which path. With Java SDK v3 (API version `2026-10-21`), each role has one name for both paths.

For user content blocks, `addUserMessageOfContentBlockParams` replaces v2's `addUserMessageOfBlockParams` and the v2 beta `addUserMessageOfBetaContentBlockParams`. For assistant content blocks, `addAssistantMessageOfContentBlockParams` replaces `addAssistantMessageOfBlockParams` and the beta `addAssistantMessageOfBetaContentBlockParams`.

The new names apply on the builders of four classes: `MessageCreateParams`, `StructuredMessageCreateParams`, `MessageCountTokensParams`, and `BatchCreateParams.Request.Params`. If the quote service also counts tokens or submits Message Batch requests with lists of blocks, those calls need the same edit.